`.auto_pager()` is how the Rust SDK walks all pages of a Claude Admin API list, for instance the members of an Anthropic organization. Its alternative, `.await` applied to the same list call, gives back one page. Both depend on enabling the Admin API in the project first.

```bash
cargo add anthropic --features admin
```

```rust
// every page
client.beta().organization().users().list(UserListParams::new().limit(10)).auto_pager()
// one page
client.beta().organization().users().list(UserListParams::new().limit(10)).await
```